**Q: I've done OAuth plenty of times. With a Zoom App, `authorize()` sends the user out to a browser and back, right?**

It doesn't. In the Zoom Apps SDK (`@zoom/appssdk`), `zoomSdk.authorize(options)` triggers In-Client OAuth, with no browser redirect. You pass a `codeChallenge` and a `state`, and the `onAuthorized` event then fires with `{ code, state }`.

```javascript
await zoomSdk.authorize({ codeChallenge: '...', state: '...' });
// onAuthorized event fires with { code, state }
```

The API reference in the Zoom plugin for Claude lists a second method under Authorization APIs, `promptAuthorize()`. It takes no arguments and prompts guest or authenticated users to authorize.

```javascript
await zoomSdk.promptAuthorize();
```